Priya maintains a nightly script that uploads her company's plugin files to Claude. Some nights it fails with a 409, and her log records only the status number, so she cannot tell what clashed.

Her script calls the Create Plugin endpoint of the Plugins API, `POST /v1/organizations/plugins`. When one of this endpoint's specific errors occurs, the code is the value of `error.details.error_code` in the response body. A 409 can be `plugin_name_taken` or `skill_name_taken`, so that field is what she should log:

```bash
jq -r '.error.details.error_code' response.json
```

The endpoint can also return the general HTTP errors that any method can return, so her script needs a fallback for failures outside the specific list. The Plugins API serves Claude Enterprise organizations only. It is not available to Claude Platform (Claude Console) organizations or to organizations with HIPAA readiness enabled.